**Output that belongs to nobody's message**

Elif's research assistant, built with the TypeScript Agent SDK, files every reply under the message that caused it. Occasionally a turn produces frames with no `user_message_uuid`, the field that echoes the answered message's `uuid`, although she sets `uuid` on everything she sends.

One expected cause is a turn started by a prompt Claude Code generated itself. Apart from continuations of interrupted turns, which have their own rules, such a turn answers no message of hers at first, so its frames carry no echo. Her code should accept these frames as unmatched.

The situation can change within the turn. If Claude Code picks up one of her regular messages (sent without `isSynthetic: true`) between tool calls, the turn answers that message from then on and echoes its `uuid`. That pickup echo requires Agent SDK v0.3.265 or later; earlier versions echo nothing on these turns.